**Finding the `bedrock-runtime` client in a polyglot codebase**

Services written in different languages reach Claude on Amazon Bedrock (`bedrock-runtime`) under different identifiers. A Go service uses `bedrock.WithLoadDefaultConfig()`, a Rust one `bedrock::Client`, and a Ruby one `Anthropic::BedrockClient`. In C# look for `AnthropicBedrockClient`, in PHP `Bedrock\Client`, and in Java `BedrockBackend`. The SDK package for Amazon Bedrock that supplies the `bedrock-mantle` client supplies this one too. All six identifiers correspond to the client called `AnthropicBedrock`.